The developer of an aquarium-care helper is writing a function that answers yes or no to "was this model call paid for?" His first draft returns yes only when a model answered, and the helper, built on `claude-sonnet-5-6`, hands refused questions to a backup model.

That handoff is server-side fallback, a beta feature (header `server-side-fallback-2026-07-01`) on the Claude API and Claude Models on Google Cloud (Anthropic managed). Each try on a model is an attempt, and his function needs four branches:

- An attempt that answered the request is billed.
- An attempt that declined partway through its output is billed, including output a non-streaming response omits.
- An attempt that declined before any output is billed only when its category is one of the billed categories.
- An attempt that couldn't start, or that sticky routing skipped, is not billed.

Sticky routing skips the first model on later turns that keep `fallbacks`.